Mei has just joined a retailer as a junior fraud analyst. Before she starts asking questions about shady visitors, she wants to know what information is actually collected about them, and where on the site it comes from.

Her team uses Fingerprint, and the listing for the Fingerprint connector in the Claude marketplace describes the data. Fingerprint captures device intelligence signals, which include bot detection, VPN usage, browser tampering and visitor behavior. It captures them on a site's highest-risk pages and actions, and the listing gives login, checkout and account creation as examples. This is the data that the connector lets Mei query through Claude. A question about bots at checkout or VPN usage during account creation draws on signals of exactly these kinds.